Kwame keeps a few personal shortcuts for Claude Code inside his team's repository: a custom slash command, a subagent and an output style. He listed them in `.gitignore` so that they never get committed. On his old install Claude Code does not offer them, and he has been commenting out the ignore lines whenever he wants to use one.

Updating removes the chore. Claude Code 2.0.28, released October 27, 2025, changed discovery of custom slash commands, subagents and output styles so that it no longer respects .gitignore. From that version, being ignored by git stopped being a reason for these three kinds of customization to go undiscovered, so Kwame can leave his ignore lines alone.

The reverse also follows: adding a command, subagent or output style to `.gitignore` is not a way to hide it from discovery. He confirms his version with `claude --version`.